Fatima has written a custom function for her accounting team's agent and now has to list it among the things Claude may use. Her first instinct is to type the bare name, `check_policy`.

The Claude Agent SDK for Python expects a longer form. Custom tools reach the agent through an in-process MCP server built with `create_sdk_mcp_server`, and their names in `allowed_tools` follow the pattern `mcp__{server_name}__{tool_name}`, with double underscores between the parts. A server named `expense` with a tool named `check_policy` gives `mcp__expense__check_policy`:

```python
from claude_agent_sdk import ClaudeAgentOptions, create_sdk_mcp_server, tool

@tool("check_policy", "Look up the expense policy.", {"category": str, "amount": float})
async def check_policy_claude(args):
    return {"content": [{"type": "text", "text": "limit: 75.0"}]}

policy_server = create_sdk_mcp_server(name="expense", tools=[check_policy_claude])
expense_system_prompt = "You approve or flag expense submissions."

expense_options = ClaudeAgentOptions(
    model="claude-sonnet-5-5",
    system_prompt=expense_system_prompt,
    mcp_servers={"expense": policy_server},
    allowed_tools=["mcp__expense__check_policy"],
)
```

The last part is the first argument of `@tool`, not the Python function name `check_policy_claude`.